Per-message effort, in beta on the Claude Messages API, works through a `role: "system"` message in `messages` that carries `output_config.effort`. The effort level changes at that point in the conversation. When the message has empty `content` and does nothing except set effort, it is allowed after any turn, although it must be placed after everything that was already sent. If it stands next to another system message that carries content, the two are judged together under the placement rule for content.